`completed` and `failed`, two values of the `status` field that async tools use on `tool_result` blocks in the Claude Messages API, each have an equivalent written without that field. `status: "completed"` matches a block that sets neither `status` nor `is_error`. `status: "failed"` matches `is_error: true`, and its `content` likewise has to be non-empty text. Choose one style per block, since `status` and `is_error` can't be combined, even when `is_error` is `false`. Async tools run on Claude Opus 4.8 and newer models.